**Briefing: the QuickDesign skill's position on camera motion**

*What it is.* QuickDesign is a skill in the anthropics/claude-plugins-community repository. One of its reference files, `first-frame-not-camera-motion.md`, addresses prompts for multi-segment videos generated with Seedance R2V (reference-to-video, which the QuickDesign CLI lists under Seedance 2.0).

*The position.* A segment's prompt should state its starting composition, whether wide, medium, close or over-shoulder. It should leave out any camera-motion arc, and the file counts a static hold as one, together with a slow zoom-in and a pull-back.

*The stated problem.* Within a segment of 4-15 seconds, camera direction is unreliable from one Seedance call to the next. The file names three ways it fails:

- It is ignored, and Seedance chooses its own motion anyway.
- It is randomized, so that three segments come out with three visibly different motion personalities.
- It adds prompt noise that competes with the scene description and the quoted speech.

*What still moves.* Omitting camera direction does not remove movement, because the file credits Seedance R2V with adding natural micro-motion by itself, including subject breathing, slight head turns, hand gestures and ambient parallax.

*The permitted kind of motion.* Subtle movement by the character, tied to a specific beat, may be written into the prompt as an action line. The test is whether the sentence describes the subject or the lens. "Her head turns toward the camera with a soft smile" describes the subject, and the file says Seedance respects lines of this type well. "The camera slowly orbits around her" describes the lens and is classed as pure camera direction, which is unreliable.